A manufacturer's operations team wants Claude Enterprise to reach a parts-catalog MCP server, but its Argo CD is older than 3.1. The engineer has a verified chart digest and needs some way to make deployments stick to that chart.

Before Argo CD 3.1, the MCP tunnel chart is deployed through a source with a `chart` field, and that field's kind of source accepts only a version. Pinning by digest, as the `oci://` source does on 3.1 or later, isn't the route here.

The engineer gets the same assurance from a registry instead. She copies the verified chart to a registry that her team controls and that has immutable tags. Then she points the Argo CD source at that copy and sets the exact chart version, so the version keeps referring to the chart she verified.